A property-management software company uses one Amazon S3 bucket for its tenant-messaging workspace on Claude Platform. A developer now points a second workspace, for lease summaries, at the same bucket. Objects keep arriving under `slab/`, and she is ready to call the change done.

Those objects aren't evidence. In Enterprise Frontier Safeguards (EFS, in beta), the usual check is to send non-sensitive test requests and watch for new objects under `slab/` or `safeguards-data/slab/` in the bucket chosen under **Sealed Safety Data storage**. That bucket receives prompts, responses and model reasoning encrypted in Anthropic's format. When another workspace already sends data there, new objects don't show that the selection took effect for the workspace just configured.

For a shared bucket like this one, she asks her Anthropic account team before sending real lease traffic, and sends only test requests with no sensitive data in the meantime.